**I'm new to this kit. Why would a dispatch table matter when choosing a file to stress-test a Python-to-TypeScript port?**

In the run1-toml dogfood of Anthropic's `code-migration-kit-with-claude-code`, which migrated the Python library toml 0.10.2 to TypeScript, the dispatch table mattered because it tested two mappings. The chosen file, encoder.py, has a dispatch table named `dump_funcs` at lines 135-141. The selection note, `selection.md`, says it "tests dict->object + function-map mapping", meaning the mapping from a dict to an object and the mapping for a function map. That was one of the four listed reasons encoder.py became the stress-test file.